Two flaws turn up in the test set for a Claude API application. One makes scores somewhat noisier without changing which prompt wins. The other is a train/test split picked by baseline score, which is likely to make the reported numbers actively misleading. The split goes near the top of the write-up. The noise issue goes further down, because anything that adds noise or narrows generality without flipping a conclusion counts as a lower-severity finding in an eval audit.